Setting up an event website, putting together a registration form, keeping track of guests, arranging their seating, sending out a campaign and producing a report can all happen inside one conversation with Claude. The Claude marketplace listing that describes this belongs to the RSVPify connector, which lets users carry out those tasks in the RSVPify event platform while they stay in the chat.